**Plan, status and SDK path for reading Claude's Slack configuration**

Reading Claude's Slack channel settings from code depends first on the kind of organization: access is limited to Claude Enterprise. The interface is also still a beta, identified by the header value `experimental-claude-tag-2026-10-21`. Python developers reach it by following `client.beta`, then `organization`, then `claude_tag`, which gives the full path `client.beta.organization.claude_tag`. The feature behind that path is the Claude Tag API.